A plugin missing from a git-based marketplace in Claude Desktop may have a folder or manifest that is a submodule, or a link that the app can't copy. Replacing it with real files and then updating the pin is the remedy. The cause dates to 2026-12-01, when v18.19841.1 started copying the files behind symbolic links and fetched such marketplaces again, pinned commits included. It applies to third-party (3P) deployments and their git entries in `allowedPluginMarketplaces`.